**Q: Monday morning, inbox overflowing. Can Claude sort out what matters?**

It can, if your Outlook inbox is connected through the Microsoft 365 connector. As part of weekly planning, Claude can triage messages into tiers such as urgent, high priority, and can-wait. Ask it to flag three things in particular: emails from the weekend that you need to handle, threads from last week that turn urgent this week if ignored, and people who are blocked until you respond. The output might put a colleague's budget request with two follow-ups under "respond today," roadmap comments under "this week," and industry updates in a batch for Thursday.